Writing the tool loop by hand, keeping track of conversation history in the application, and supplying a sandbox of one's own describe one of the two ways to build on Claude Platform. A developer takes on that work in exchange for low-level control and direct access to Claude models. The approach is also the best fit when a single-turn response is all that is needed. This path is the Messages API.